**Modeling a product that comes in several sizes, colors or tiers**

When a store sells an item by size, color or tier, a backend built on anthropics/commerce-agents has to distinguish the product from its individual versions. Adding to the cart, changing a price and restocking all use the id of one version, while the gates (the provenance and cap checks) hold the id of the product as a whole. Each version is a variant record with `option_values` and `variant_of`; the whole product is a family record with `options`. For mapping common catalog models, and for figures a platform cannot supply, the guide is `docs/backends.md`.